The Meeting SDK Web reference "Web: SharedArrayBuffer and Gallery View", part of the partner-built Zoom plugin for Claude, warns about where a Zoom Meeting SDK Web app is embedded. It advises against embedding the app in contexts that break cross-origin isolation, and it gives some iframes and proxies as examples. The warning applies to some iframes and proxies rather than to all of them, and it is the second of the reference's three actions.